**Incident states in Anthropic's On-Call Kit**

The On-Call Kit (GitHub repository anthropics/oncall-kit) is a reference implementation that puts Claude in a team's Slack incident channel. It is not maintained and does not accept contributions. It tracks open incidents through four states: active, stale, mitigated and resolved.

An incident becomes active when a human declares it. When a human ships a fix, it moves to mitigated, a state in which Claude's job is to watch the metrics land. If the symptom comes back, the incident is active again. Resolved can be reached from three places: a human confirms that a mitigated incident is done, or a human closes an active or stale one. Only a human marks anything resolved.

Stale describes an active incident that has been quiet past the policy window. This is the one transition that Claude drives, and the kit constrains it. Claude may raise the flag only on three independent signs of abandonment, and it posts the evidence along with the flag. The kit calls the flag "a nudge, never a closure." A human who posts an update returns the incident to active.

Each incident also feeds the kit's upkeep. After setup, the fastest of three loops runs per incident: triage, verify, log. A weekly loop covers the handoff with on-call health, a drift check and promotion PRs, which move recurring patterns into reference files. A quarterly loop replays incidents to re-validate, especially after infrastructure changes.

Wrong diagnoses fall under one rule: "fix the playbook that produced it, not just the answer." A one-off miss is corrected in the thread, while a repeated miss means that a playbook file needs amending. The idea comes from the migration kit, anthropics/code-migration-kit-with-claude-code.